**Q: Before I demo this to my manager, I'd like to be able to narrate it. With web search and web fetch both enabled in a Claude Messages API request, what happens between my prompt and the answer?**

Take a request to `claude-opus-5-6` that says "Find recent articles about quantum computing and analyze the most relevant one in detail." The work goes in four stages:

1. Claude runs web search to find relevant articles.
2. It picks the most promising of those results.
3. It calls web fetch to retrieve their full content.
4. It writes a detailed analysis with citations.

Search does the discovery and fetch does the full reading. For the citations in the last stage, this setup has `"citations": {"enabled": True}` (Python) on the web fetch tool definition.